**Q: Repo skills always come from the default branch, don't they? I'd like to hold production agents at a known commit.**

The default branch is only the fallback. In Claude Managed Agents (beta), skills discovered in a mounted GitHub repository follow whatever state of the repository is checked out. If the `github_repository` resource sets `checkout` (`Checkout` in C# and Go) to a branch or commit, the session loads the skills as they exist there. When the resource sets no `checkout`, the repository's default branch is used. Setting `checkout` to your known commit makes sessions load the skills from that commit instead of from the default branch.